An IT manager at a property agency reviews each add-on before staff install it. She wants to know whether this one reaches past prospect records into accounts and payments. The add-on is the Supersei CRM connector, which lets Claude run a workspace in the Supersei sales CRM, and its Claude marketplace page lists its tools, the named actions Claude can use. That list does include organisation and billing tools: `create_organisation`, `change_organisation_plan`, `change_organisation_admin_email`, `create_billing_checkout`, `cancel_subscription`, `create_coupon` and `create_order`. Other entries are `add_product_feature`, `add_knowledge` and `add_ticket_comment`. For her review, she can set these names beside the listing's statement that Claude signs in with the user's Supersei email, inherits the user's role and works with exactly that user's permissions.